**Q: A teammate says the invite link I sent for our Claude organization stopped working. How can I check what happened to it?**

Query the Claude Compliance API activity feed (`GET /v1/compliance/activities`), which records changes to an organization's invite link under three activity types:

- `org_invite_link_generated`: an invite link was generated.
- `org_invite_link_disabled`: the invite link was disabled.
- `org_invite_link_regenerated`: the invite link was regenerated, which invalidates the previous link.

The last two are the ones to look for. If someone regenerated the link after you shared it, the copy that your teammate has is the invalidated one. Each activity has an `actor` and can include `created_at`, so you can see who or what made the change and when. The `activity_types[]` query parameter narrows the feed to these types.